**The call count that vanished**

Lucía's script divides each employee's Claude cost by the number of calls they made. It broke the day she split costs into components, because the count came back empty.

Her insurance company uses the legacy Claude Enterprise report `GET /v1/organizations/analytics/user_cost_report` with a `read:analytics` key. In it, `requests` is the number of API requests in the row's scope. The field is null whenever `group_by` includes `cost_type` or `token_type`, since the count has no per-component attribution. Lucía reads the count from the ungrouped response, fetched with a second request.

One more case affects her ratio. For sandbox or code-execution events, `requests` counts execution spans rather than HTTP requests, and those rows surface with `product: null`. Anyone starting a new integration should call `GET /v1/organizations/analytics/cost` in the Usage and Cost Analytics API instead.